Halfway through a long refactoring session, a game developer is tired of his terminal flickering as Claude Code writes. He does not want to quit and lose his place, and he also dislikes the view jumping downward while he reads earlier output.

Claude Code 2.1.110, released April 15, 2026, added the `/tui` command and a matching `tui` setting. Running this switched to flicker-free rendering within the same conversation, so nothing had to be started over:

```
/tui fullscreen
```

The same release added a config option named `autoScrollEnabled` for his second complaint. It let a user disable conversation auto-scroll, and it applied to fullscreen mode. The developer could switch to fullscreen first and then turn auto-scroll off through that option.